Hui Min Yadav, a data analyst at an architecture practice, is designing a spreadsheet of how the firm's agents delegate. She needs to know which columns make sense for helpers defined on the fly and which for saved ones.

The schema of the `anthropic_beta_agents` data source in the Anthropic Terraform provider settles the layout. Under `items.multiagent.multiagent_20261001.subagents.enabled`, `inline_agents` covers whether the agent can define unsaved agents when it spawns session threads. It has `disabled` and `enabled` nested attributes, and neither lists attributes of its own. By contrast, `predefined_agents` lists saved agents, and each entry has two fields:

```text
subagents.enabled.inline_agents.disabled
subagents.enabled.inline_agents.enabled
subagents.enabled.predefined_agents.id        (String)
subagents.enabled.predefined_agents.version   (Number)
```

Her sheet therefore has no per-agent fields to record for inline agents, and two columns per predefined agent: a text `id` and a numeric `version`.